A developer who needs an agent's `system`, `tools` or `metadata` in Claude Managed Agents on Amazon Bedrock (beta) will not find them in the results of `GET /anthropic/v1/agents`. The agent has to be retrieved by its `id`, with `version` supplied when the wanted version is not the current one. The reason is that a list returns each agent in a reduced form, the `BetaManagedAgentsBedrockAgentListItem` object, which holds only some of the agent's fields.